A bicycle retailer wants a quality-review tool in which supervisors replay what a support agent did during a conversation. The developer expects to request separate AWS permissions for the history, the live feed and the attached resources.

One IAM action handles all of it on Claude Platform on AWS. `GetSession` authorizes reading the session's metadata (`GET /v1/sessions/{id}`), its events and event stream, which form the conversation history (`/events`, `/events/stream`), its resources (`/resources`, `/resources/{id}`), and its threads (`/threads`, `/threads/{id}`) together with each thread's `/events` and `/stream`.

Several managed policies already contain the action. `AnthropicReadOnlyAccess`, `AnthropicInferenceAccess` and `AnthropicLimitedAccess` include it through their `Get*` wildcards, while `AnthropicSelfHostedEnvironmentAccess` grants it explicitly. For the review tool, the developer can allow `aws-external-anthropic:GetSession` directly or attach `AnthropicReadOnlyAccess`.